When speed is the priority in a move to Claude Sonnet 5.6, where thinking can't be switched off, three options apply in a fixed order. Setting `output_config={"effort": "low"}` comes first. A prompt asking the model to think less comes next, at a possible cost in quality that weighs most on reasoning tasks. If both fall short, the last resort is running Claude Sonnet 5.5 with thinking off, where the Messages API setting is `thinking={"type": "between_tools"}` rather than type `"disabled"`.